# How to choose a route for sending documents to Claude

The route a document takes into the Claude API decides whether the work is eligible for zero data retention (ZDR, either Legacy ZDR or the beta Enterprise Frontier Safeguards EFS ZDR) and for HIPAA readiness. Follow these steps if your organization has one of those arrangements.

1. **Send PDFs inline.** PDF support on `/v1/messages` is eligible for both ZDR and HIPAA readiness. The HIPAA eligibility applies to PDFs sent inline through the Messages API and does not extend to PDFs supplied through the Files API.
2. **Know what an upload costs in retention.** The Files API (`/v1/files`) is eligible for neither arrangement, and it holds each file until you explicitly delete it or its configured expiration arrives.
3. **Measure first.** `/v1/messages/count_tokens` counts tokens before you send a request and is eligible for both arrangements.
4. **Add grounding and placement features.** Citations, search results (`search_results` source) and data residency (`inference_geo`) qualify for both. So do mid-conversation `role: "system"` messages, which travel the standard inference path and leave nothing stored server-side after the response.
5. **Think before batching.** `/v1/messages/batches` requires async storage, retains data for 29 days, and is eligible for neither arrangement. For some organizations, the Batch API refuses new batches under EFS ZDR or with Anthropic Human Review turned off.
6. **Check any container-based step.** Programmatic tool calling (`code_execution` tool) runs on code execution containers, keeps data for up to 30 days, and also qualifies for neither.

With HIPAA readiness enabled, don't send protected health information (PHI) through a feature that is not HIPAA eligible, and don't rely on the API to block it. Consult the HIPAA Implementation Guide for what your BAA covers. For EFS ZDR, these ratings cover `api.anthropic.com` only.